**Two kinds of line item for a ski-resort concierge**

Guests at a ski resort message a concierge bot that checks lift status through the resort's own function and looks up road closures online. The finance lead asks which of these abilities needs its own budget line.

The lift-status function is a client-side tool. The Claude API prices a request that uses it like any other request: input tokens, including whatever is in the `tools` parameter, plus the output tokens generated.

The road-closure lookup uses web search, a server-side tool. Server-side tools can add a usage-based charge on top of tokens. Web search charges per search performed, at $10 USD per 1,000 searches on the Claude API, and the search results also count as input tokens. The budget therefore needs a token line covering both abilities and a separate line for the number of searches.